Six callbacks are overridden in the Zoom plugin's Android sample for Zoom Contact Center chat. `onEngagementStart(engagementId: String)` and `onEngagementEnd(engagementId: String)` each receive an engagement ID. `unreadMsgCountChanged(count: Int)` takes an integer count, `onClientEvent(event: ClientEvent)` takes a client event, and `onLoginStatus(status: IMStatus?)` takes a nullable status. `onError(error: Int, detail: Long, description: String)` has three parameters. All six belong to the `ZoomCCChatListener` object that the chat pattern, in the anthropics/knowledge-work-plugins repository, passes to `service.addListener`.